**Where does `migration/manifest.tsv` come from in the Claude Code Migration Kit?**

It is generated as the closing action of the dependency-map prompt, once a review round is clean. Claude builds this work manifest from the migration order:

```
python3 scripts/make_manifest.py --order migration/depmap/order.txt --out migration/manifest.tsv --sub '<source prefix>=<target prefix>' --sub '<source ext>=<target ext>'
```

The two `--sub` substitutions encode the naming rules in §4 of the rulebook. Claude reports the unit count from `wc -l` and not as a narrated total. The file matters later because the queue in prompt 04 reads `migration/manifest.tsv`. A round is clean only when both skeptic reviewers find no missed edges and no invented ones.